Should account links hang off the person or off the firm? A developer of a floor-plan sketching tool asks this because several architects from one practice log in with Claude accounts, and she has drafted a scheme that groups their links under the practice.

Signing in with Claude (beta) settles it for sign-ins that ask only for sign-in scopes. The sign-in connection, meaning the lasting link between the app and a Claude account, belongs to the user and not to an organization. Each user has at most one with a given app, so five architects have up to five separate connections. In the Claude Console these appear with the type `individual`. An organization that linked the app for billing is a different case and is managed as a linked customer. She should key each sign-in connection to one architect.